A crossword constructor's app has Claude build a word list in one request and filter it in the next. The developer currently pastes the entire list back into each prompt, because the saved file seems to vanish.

It vanishes because a Messages API request using the code execution tool (Claude's sandbox for Bash and files) without a `container` argument runs in a new container. The Python SDK exposes that container's ID as `response.container.id`; passing it back reuses the container and its files:

```python
client = anthropic.Anthropic()
tools = [{"type": "code_execution_20250825", "name": "code_execution"}]

response1 = client.messages.create(
    model="claude-opus-5-6",
    max_tokens=4096,
    messages=[{"role": "user", "content": "Save 200 five-letter words to '/tmp/words.txt'"}],
    tools=tools,
)

response2 = client.messages.create(
    container=response1.container.id,
    model="claude-opus-5-6",
    max_tokens=4096,
    messages=[{"role": "user", "content": "List words in '/tmp/words.txt' ending in E"}],
    tools=tools,
)
```

Containers expire 30 days after creation. Referencing an expired one returns an error; resending without `container` gets a new one.